Rohan, who maintains Terraform for a research lab, adds a block choosing where a workspace's retained data is kept, and the apply fails. His organization is already enabled for External Storage, so he looks for something missing in the resource itself.

The block is `inference_data_privacy` on `anthropic_beta_workspace`, in the Anthropic Terraform provider (public beta). It sets where the workspace's retained inference data and transcript copies go, and whether Anthropic's human review applies. It needs `efs-2026-10-01` in `betas`, the list of values sent in the `anthropic-beta` header. Without that value, an apply that sets the argument fails, and Terraform reads no value for it. Rohan adds the line:

```terraform
betas = ["efs-2026-10-01"]
inference_data_privacy = {
  safeguards_storage = {
    external = {
      external_storage_id = anthropic_beta_external_storage.example_beta_external_storage.id
    }
  }
}
```